**Q: I just installed Anthropic's Small Business plugin. If I approve a post in the social-content-engine skill, Claude posts it to my Instagram right away, correct?**

No. The social-content-engine skill, part of the Small Business plugin in Anthropic's `anthropics/knowledge-work-plugins` GitHub repository, tells Claude to stage social posts and never to publish them. Staging means setting a post up for later: either as a scheduled post in a HubSpot campaign queue or as a row in a scheduling CSV. The rule holds on both paths. Its purpose is to leave go-live in the business owner's hands, so that you can still cancel or edit a post. A post scheduled in HubSpot will go out automatically at its send time unless you cancel it before then.